**Q: What setting lets us look into customer misuse with EFS on Google Cloud, and what lands in the bucket because of it?**

Keep this line in the `anthropic_cms` module block of your `main.tf`:

```hcl
contents = "records_transcripts_cases"
```

Reviewing possible misuse as a platform for Enterprise Frontier Safeguards (EFS, in beta) on Claude models on Google Cloud (Google managed) depends on it. With the line in place, your Cloud Storage bucket holds three things:

- **Records**, meaning encrypted copies of prompts and responses.
- **Safety Cases**, which are there for you to review.
- **Readable text copies** of flagged prompts and responses.

The readable copies cover the prompts and responses that were flagged, while records are stored in encrypted form.